# Troubleshooting: Access Denied in a Claude Enterprise Organization with IP Allowlisting

**Applies to:** Claude Enterprise plans with IP allowlisting turned on. IP allowlisting is a feature that restricts access to Claude to an organization's approved IP addresses.

## Symptoms

- You open an artifact and see an access-denied message where the content should be.
- Live editing and collaboration in Claude Docs are unavailable to you.
- A connected tool can't access Claude Docs.

## Likely cause

Your request is coming from an IP address that isn't on your organization's allowlist. Anthropic checks the source IP address of each authenticated request against that list and blocks the ones that don't match. All three symptoms fit this cause. Someone in the organization who opens an artifact from an unlisted address gets the access-denied message instead of the content. Live editing and collaboration in Claude Docs work only from allowlisted addresses, and the same restriction covers access to Claude Docs from connected tools.

## What to do as a user

Consider which network you are on, since access is denied whenever a request originates outside the allowlist. If you believe you are being blocked in error, contact your IT administrator.

## What to check as an IT administrator

Compare the user's source address with the CIDR ranges (blocks of IP addresses) that your organization submitted for its allowlist. That list should include office locations, VPN exit points and any other approved access points. Omitting a required range could lock users out of Claude, so a VPN exit point or an office missing from the list would account for a block on someone working from an approved location.